From any incident block, open item or alerts-table row in an oncall handoff report, the reader can reach the Slack thread in which that entry was handled, and also its incident channel if one was opened. More broadly, incidents, threads, monitors, changes and tickets are linked whenever someone might want to open them. This linking rule is one of the writing rules in the handoff report template that the `oncall-handoff` skill of the claude-tag-oncall plugin (anthropics/claude-tag-plugins) uses.